Cloud environments in Claude Managed Agents (beta) are those whose configuration carries `type: cloud`. An environment describes the sandbox an agent works in, and this type makes it a cloud sandbox that you can customize with options such as `packages` and `networking`. The type does not cover sandboxes that run on your own infrastructure. Those are self-hosted sandboxes, the alternative to cloud environments.